A game studio's tools programmer reuses an old script for generating character dialogue. The script adjusts how varied the wording is, and after she points it at Claude Opus 4.8 every request is rejected.

The cause is the sampling settings. On Claude Opus 4.8, a request with a non-default `temperature`, `top_p`, or `top_k` gets a 400 error. A custom value for any one of the three is enough to trigger it. This behavior is not new to the release, since Claude Opus 4.7 works the same way.

Her fix is to search the script for those three parameter names and remove the custom values, so that requests to `claude-opus-4-8` leave all of them at their defaults.